**Running git commands in Claude Code without approving each one**

To have Claude stage and commit changes with no approval prompt per git command, write a skill and invoke it yourself with `/commit`. Each permitted command becomes a `Bash(...)` pattern, and the patterns sit on one frontmatter line with spaces between them:

```yaml
---
name: commit
description: Stage and commit the current changes
disable-model-invocation: true
allowed-tools: Bash(git add *) Bash(git commit *) Bash(git status *)
---
```

The field that grants this pre-approval is `allowed-tools`. Its grant in the main conversation ends when you send a message after the invoking turn is over.